**Q: Claude found my OneNote notebook through Microsoft 365 in Claude Desktop but says it can't open it. If it can see the file, shouldn't it be able to read it?**

Finding and reading are separate here. Through the Microsoft 365 connector in Claude Desktop (Claude for Government), Claude can locate a OneNote file, but it can't open OneNote notebooks or read the pages inside them. There is a workaround for getting your notes into the conversation. Export the pages you need from OneNote as a PDF, then save that PDF to OneDrive or SharePoint. Claude can read the PDF from either location through the same connector, so you can then point it to the exported file and ask your questions.